**Our vendors show up under all sorts of names: trade names, initials, subsidiaries. Do I need the exact legal entity before I use vendor-check from Anthropic's legal plugin?**

No, the exact legal name isn't required up front. The vendor-check skill in Anthropic's Legal Productivity Plugin tells Claude to handle common variations when it identifies the vendor. These include a full legal name versus a trade name, such as "Alphabet Inc." versus "Google"; abbreviations, such as "AWS" versus "Amazon Web Services"; and parent/subsidiary relationships. If the name is ambiguous, the skill instructs Claude to ask you to clarify. For vendor groups, such as a vendor with multiple subsidiaries, Claude is told to ask whether you want a specific entity checked or the entire group.